**Can a script tag a private project?**

Private projects can be tagged by code, even when the person running it couldn't edit them in claude.ai, where edit access is the condition for setting tags. What makes this possible is an Admin API key with the project tag scopes. In the Claude Admin API's project tags beta, that key reads and sets tags across its organization's projects, apart from those that return a `404` error.